**Question:** My Claude plugin has a few skills, two commands, an agent, and a hook. Is that several directory listings or one? Also, the repo is private right now.

**Answer:** It's one listing. Submit it as a plugin bundle, the main submission type in Anthropic's directory. A bundle is a plugin folder holding any combination of skills, commands, agents, hooks, and MCP server references, and the directory lists it as a plugin with all of its components. The bundle comes from a GitHub repository, and that repository must be public before the listing goes live, so plan to change its visibility. If the plugin also points at a remote MCP server that you run, submit that server separately as an MCP connector.